**Q: How is the quality component of OEE calculated in the daily-production-report skill, and does rework count?**

That depends on whether the export has a rework column, and the Claude for Manufacturing skill states its convention on every run as a line under the OEE (overall equipment effectiveness) table. The line reads "quality = good ÷ (good + scrap)". Only when the export has no rework column does it continue with "no rework column, so first-pass yield could not be applied." Where the export does carry rework, quality is first-pass yield, calculated as good ÷ (good + scrap + rework), and the line says so instead. The skill forbids printing the no-rework caveat against an export that has the column.